A junior QA analyst at a travel booking company has been told that "something in checkout is failing." She has no project identifier and no run number, and she wonders in what order an AI agent would narrow that down.

The testdino-runs skill in the TestDino plugin (GitHub repository anthropics/claude-plugins-community) gives Claude a preferred flow of five steps:

1. Call `health` if `projectId` is not known.
2. Use `list_testruns` to find the relevant run.
3. Use `get_run_details` for one specific run.
4. Use `list_testcase` or `get_testcase_details` for deeper failure analysis.
5. Use `debug_testcase` when the user wants historical debugging context for a failing test.

The order moves from project to run to individual testcase. Two steps are conditional: `health` applies only when the project is unknown, and `debug_testcase` applies only when she wants history on the failing test.